**Briefing: the Recipe360 plugin in the Claude marketplace**

Recipe360 is a plugin listed in the Claude marketplace on claude.com, at https://claude.com/marketplace/plugins/recipe360. Its subject is the repeatable data workflow, which the plugin calls a *recipe*.

**What the listing claims.** The opening lines of the listing read: "Your AI runs your data workflows the same way every time, on any model, with a record of every run. Your data stays on your computer." Four claims are packed into those two sentences:

1. Workflows run the same way each time.
2. This holds on any model.
3. Every run is recorded.
4. The person's data remains on their own computer.

**What is included.** Two items come with the plugin, and their names differ only in capitalization. The first, Recipe360 with a capital R, is marked "Runs on your computer." The second, recipe360 in lowercase, runs a person's recipes through Recipe360. Its description gives the purpose of that arrangement: "so the result is identical every time, on any model, with proof."

**When recipe360 applies.** The description of the lowercase item also says when to use it. The occasions are requests from the person to run, repeat, review or audit a data workflow. Two of those verbs, run and repeat, concern carrying a workflow out. The other two, review and audit, concern examining one.

All of these statements about consistency, records, proof and where the data stays are claims that the Recipe360 listing makes about the plugin.